A job that opens a pull request containing the diff is the automated route that the openshell-policy README in anthropics/claude-quickstarts gives for updating an agent's starting network policy; running the commands manually is the other route. What it rules out is a scheduled run that passes `--apply`. The rule covers both the command that adds used grants to `policy.yaml`, `agentpolicy promote`, and the one that removes unused starting grants, `agentpolicy shrink`.